Amara builds tools for a newsroom. Her identity tokens carry one field holding a team name and another holding a true-or-false flag, and she is reading existing rules to learn how each field can be checked.

The `anthropic_federation_rules` data source in the Anthropic Terraform provider (public beta) exposes a federation rule's `match.claims`, a map of strings with exact-match `{claim: value}` pairs. These are compared against top-level claims, the named fields in the JWT. Only string-valued claims can be matched this way. Her team name, if it is a top-level string, fits `claims`. The boolean flag does not, and non-string claims are handled with `match.condition`, the rule's CEL expression field, instead.

```hcl
data "anthropic_federation_rules" "all" {}

output "claim_pairs" {
  value = { for r in data.anthropic_federation_rules.all.items :
    r.id => r.match.claims }
}
```